**Which borrowed examples need editing for a self-hosted server**

How an example finds its server decides whether you edit it. The official SDK and the `ant` CLI take the address from `ANTHROPIC_BASE_URL` and the key from `ANTHROPIC_API_KEY`, so their examples from the hosted Managed Agents guides call your self-hosted Claude Managed Agents server from any terminal that has both set. A command like this one needs no address typed in:

```bash
ant beta:agents list
```

A cURL example spells out the hosted address instead. Before running it, substitute `$ANTHROPIC_BASE_URL` for `https://api.anthropic.com`.